Auto mode checks are reviews of Claude's actions that take place before those actions run in a Claude Code session in auto mode. With Claude Code configured for Claude Models on Google Cloud (Anthropic managed), the Claude API that Anthropic runs through a Google Cloud project, Claude Code asks that service to perform the checks. This is the default behavior in auto mode.